**Different query strings, same storage**

Two URLs that differ only in their query string count as one address for browser storage, which considers just the scheme, host, and port. That rule explains a result that can surprise administrators of Claude for M365. Organization-specific configuration travels in the query string, yet the install still lands in the store shared by all other installs on the device. The manifest that carries such configuration is the third-party manifest, made for a single organization.